**Writing to an EHR requires opting in**

Write tools that act on an electronic health record (EHR) become available only after a user explicitly opts in to a scope when logging in; without that step, the connection only reads. Even with the scope granted, those tools should not be aimed at a production EHR, according to the plugin's README. This is how the FHIR connector of Claude for Healthcare behaves, in the experimental plugin that Anthropic provides for evaluation against test or sandbox systems.